An invite to a Claude organization that goes out again has its own activity type in the Compliance API feed, separate from the original send. The entry can show the destination address in `invited_email`, along with what the invitee gets upon joining: a role in `invited_role` and a seat tier in `invited_seat_tier`. Code that parses it should allow for any of these fields being absent or null. In results from GET `/v1/compliance/activities`, the type to match is `org_user_invite_re_sent`, with an underscore between `re` and `sent`.